The Catalyst Checklist is Step 4 of the earnings-preview skill in Anthropic's anthropics/financial-services repository. It asks Claude to identify the 3-5 things that will determine the stock's reaction to an earnings report. The template shows three kinds of entry. One is a metric compared with consensus or with the whisper number (an estimate from buy-side surveys), plus why it matters. Another is a guidance item and what the buy-side expects to hear. The third is a narrative shift, such as strategic changes, M&A or restructuring.